**Handover note: the desktop automation agent, midway from Claude Sonnet 4 to Claude Sonnet 5.6**

Marek, here is where the C# agent stands. It calls the Messages API with a computer use toolset and two user-defined tools.

**Finished**

- I deleted four beta headers that Claude Sonnet 5.6 doesn't need. Two of them, `output-128k-2025-02-19` and `token-efficient-tools-2025-02-19`, are removals specific to code coming from Claude Sonnet 4. The other two, `context-1m-2025-08-07` and `interleaved-thinking-2025-05-14`, also come out of Claude Sonnet 4.5 and Claude Haiku 4.5 code. The interleaved header is unnecessary because adaptive thinking runs between tool calls automatically.

**Still open**

- Requests fail with a 400 error because we still send `fine-grained-tool-streaming-2025-05-14`. On Claude Sonnet 5.6, that header returns a 400 when it travels with a computer use or browser use toolset. Drop it, and set `eager_input_streaming: true` on each user-defined tool that needs it. For us, that is only the file-writing tool.
- Someone proposed setting effort to `max`. It is one of five levels, and it belongs at the end of our tests. Claude Sonnet 5.6 can spend many more tokens there without improving the result, or reach `MaxTokens` and return no text. `MaxTokens` is the C# and Go name for `max_tokens`, which Java and PHP call `maxTokens`.
- The weekly planning prompt needs a rewrite. When Claude Sonnet 5.6 receives a task, its time estimates usually assume that the model does the work. Our operations staff do it, so the prompt has to ask for a timeline and say that they are the ones working. My draft reads: "Give a timeline, assuming the operations staff complete each step."